On a second monitor, the builder of a grant-writing agent keeps a terminal open. She wants each step of a running Claude session to appear there the moment it happens, so she can spot where the agent goes off course.

With the Anthropic CLI (`ant`), the recipe for following a live `stream` command event by event has two parts. She passes `--format yaml`, and she leaves out `-r` (`--raw-output`, the flag that unquotes string results). Events then show as they arrive.

Skipping `--format` is a poor substitute on older installs: before `ant` 2.17.0, a `stream` at a terminal with no format opened `explore`, the interactive interface. The YAML advice is for watching, too. If she later turns this into a script that parses the stream, it should read `--format jsonl`, because the `yaml` form of streams changes in 2.17.0.